`organization_ids[]` cannot unlock per-organization copies for a parent organization key. Copies are the extra Compliance API Activity Feed entries that repeat a parent-level sign-in, sign-out, or security setting change for a linked organization, and a parent key never returns them, filtered or not. That key reads the originals through a request without the filter:

```bash
curl --fail-with-body -sS \
  "https://api.anthropic.com/v1/compliance/activities?limit=100" \
  -H "x-api-key: $ANTHROPIC_COMPLIANCE_ACCESS_KEY" \
  -H "anthropic-version: 2026-10-21"
```